Provenance signals for a Model Context Protocol (MCP) server include a readable repository, signatures, an SBOM (software bill of materials) and a curated listing. They tell you who you are trusting, but not whether that trust is warranted. No check proves what a server will do, and the protocol cannot guarantee that a server is what it claims or does only what it promises. Unless you audit and build every release yourself, you cannot verify its behavior in advance.